**Why Claude Code asks before entering some git worktrees**

A confirmation prompt before Claude Code moves into a git worktree depends on where the worktree is located. From version 2.1.206 (July 9, 2026), a worktree that was not inside the project's `.claude/worktrees/` directory needed the user's confirmation before it was entered. The change was made to `EnterWorktree`.